**Two workspaces showed up after one failed deploy. Where did the duplicate come from?**

*Our job creates a workspace through the Claude Admin API for Enterprise Frontier Safeguards (beta). The first attempt returned `workspace_created_incomplete`, the job tried once more, and now we have twins.*

The second attempt made the duplicate. `workspace_created_incomplete` means that the workspace already exists, even though the request didn't finish cleanly, so repeating the create request makes a second workspace. Change the job to stop on that response and follow the response's message. The message usually says to update the workspace that `error.details.workspace_id` names. One case differs: if your organization has Legacy Zero Data Retention (ZDR) and the message says to update the workspace, archive that workspace and create a new one.